The same text can take more tokens on Claude Opus 5.6 than on Claude Opus 4.1, 4.5 or 4.6, even though each token costs less. Teams leaving one of those three models should leave room for larger counts in their limits and estimates. Two more tasks belong to that same group of older models: verifying image costs and coordinates again if the app sends images, and moving from forced status messages to progress updates. In the Claude Opus 5.6 migration checklist for Messages API code, no newer Opus model and no Sonnet model carries this trio.